**Why learn both tools and resources before building an interactive MCP interface**

A developer who wants to deliver an interactive user interface over the Model Context Protocol (MCP) works with two of the protocol's primitives at once: tools and resources. Knowing only one of them covers half of the design, so prior familiarity with the pair is recommended. The kind of application that joins tools and resources into an interactive UI is called an MCP App.